Priya runs the platform team at a logistics company. Her team already describes its cloud setup in Terraform, and she wants the record of the encryption key that the company's Anthropic workspaces use to live in code as well.

The Anthropic Terraform provider covers this with the `anthropic_external_key` resource. The provider is installed by `terraform init` from `source = "anthropics/anthropic"`, its only official address, and it is in public beta, so breaking changes may require configuration updates.

The resource manages a CMEK external key config that belongs to the caller's organization. The config holds the identity and auth coordinates of a KMS provider, which can be AWS, Azure or Google Cloud. Configs are organization-scoped, so Priya declares the config at the level of her organization, and workspaces then attach to it.